**My stream reader loops until it sees `[DONE]`. Is that safe on `/v1/chat/completions` when a customer is paying?**

Not always. In linked billing, the beta Claude Platform OAuth feature that charges a request to a customer's linked Claude organization, a reply can be cut partway, usually because the customer's credit ran out. This is the `linked_organization_billing_unavailable` case.

On a streamed `/v1/chat/completions` request, the HTTP status is already `200` by then and stays that way. The last `data:` line holds an OpenAI error object with `billing_error` in `error.code`, and `[DONE]` never follows. Make your reader check each `data:` line for an error object and end the loop there. Match on `billing_error`, because this endpoint puts the error type in `error.code` and doesn't send the longer code.